`kubectl` finds one resource definition and misses the other three when a developer at a textile mill builds a pre-upgrade script for its dye-recipe agents. He reused one name suffix for all four.

The cluster is Google Kubernetes Engine (GKE) running self-hosted Claude Managed Agents, and the script should print which Agent Sandbox API versions the cluster has stored. Only `sandboxes` ends in `.agents.x-k8s.io` directly; the other three custom resource definitions (CRDs) end in `.extensions.agents.x-k8s.io`:

```bash
kubectl get crd sandboxes.agents.x-k8s.io -o jsonpath='{.status.storedVersions}'
kubectl get crd sandboxclaims.extensions.agents.x-k8s.io -o jsonpath='{.status.storedVersions}'
kubectl get crd sandboxtemplates.extensions.agents.x-k8s.io -o jsonpath='{.status.storedVersions}'
kubectl get crd sandboxwarmpools.extensions.agents.x-k8s.io -o jsonpath='{.status.storedVersions}'
```

If `v1alpha1` appears, the sandboxes need to migrate, because GKE's automatic upgrades replace that API with `v1beta1`. A clean result isn't the whole answer, since each environment's sandbox chart install has to be checked as well.